The n >= 2 requirement protects the incumbent slot in an eval-driven cost walk over Claude model tiers and effort levels. A cell about to become the incumbent, whose margin over the quality floor is inside the noise bar (the run-to-run variation measured from baseline repeats), gets a second run before the incumbent cost c* moves. A measured case shows why: a winner that passed at 11 of 20 on one repeat later drew 6 of 20 on the identical configuration.